**Q: I want to try a customer-managed key on one Claude API workspace and take it off again if the test goes badly. Which field does that?**

The field is `external_key_id`, but you can't take the key off afterward. It is write-once: after a key is attached to a Workspace, it cannot be detached or replaced, so choose the Workspace with that in mind.

In Update Workspace (`POST /v1/organizations/workspaces/{workspace_id}`, beta organization API), `external_key_id` is the ID of a customer-managed encryption key (CMEK) configuration. You create that configuration with the External Keys API, and CMEK has to be enabled for your organization before the field can be set. Once it is set, data stored for the Workspace is encrypted with the referenced key.

```json
{"external_key_id": "<key configuration ID>"}
```